After a refusal, a screenplay-feedback service resent the script to a backup Claude model along with the token it had received. The answer came back fine, yet the usage shows the cached prompt billed as a write.

With fallback credit (beta, header `fallback-credit-2026-07-01`), a successful response doesn't prove that the token was redeemed. The response reports the outcome in `usage.fallback_credit.status`. When the status is `not_applied`, the `reason` field names the check that failed.

The developer logs both values on every retry. Once the failed check is known, the request can be corrected, and a corrected retry can often still redeem the token within 5 minutes. After that the token has expired. If the status reads `redeemed` instead, the credit did apply, and it covers only the part that the first model read from its cache.